Samir, an operations engineer on call, is logged into a bare server with only a shell. He wants a quick command to see which organization the machine's Anthropic key is tied to, and he cannot remember how the key should be attached to the request.

A single curl command against the Claude API's Get Current Organization endpoint, `GET /v1/organizations/me`, does the job:

```bash
curl https://api.anthropic.com/v1/organizations/me \
    -H 'anthropic-version: 2026-10-21' \
    -H "Authorization: Bearer $ANTHROPIC_API_KEY"
```

The URL is `https://api.anthropic.com/v1/organizations/me`. The key travels in the `Authorization` header as a Bearer token: the word `Bearer`, a space, and then the key, which the shell fills in from the `ANTHROPIC_API_KEY` variable. The other header, `anthropic-version`, is optional and is set here to `2026-10-21`. Samir gets the organization's `id`, `name` and `type` in reply.